**Q: I maintain an MCP integration that polls for updates. Will the Tasks and Events group only write spec text, or will there be code and migration help too?**

Its charter covers both code and documentation. Reference implementations are in scope for the Model Context Protocol (MCP) Tasks and Events Working Group, meaning SDK components that demonstrate server-initiated notifications and client-side callback handling. Documentation is in scope as well: the Tasks specification, which covers MCP's durable asynchronous execution, plus specification sections on event-driven patterns and on migration guidance from polling-based approaches. That last item addresses integrations like yours, which currently ask the server for changes instead of being notified.